# Worked example: ordering latency tests for a document assistant

A team runs a Claude API assistant that answers questions about long reports and spreadsheets. They want it faster, and neither their requirements nor their latency profile says which change to try first. Their candidate list reads: lower the effort, enable streaming, add prompt caching, stop pasting whole reports, try fast mode, switch model.

With no order imposed, they sort the list by risk and test in the default sequence.

**Round 1: request and display settings.** Caching and streaming go here, along with thinking display. These seek to cut the wait, or its visible portion, with no change to what the model can do. One engineer suggests shipping them untested for that reason. The team declines, because no kind of lever is exempt from the eval, their set of test tasks.

**Round 2: loop and output changes.** This group covers input tokens, the agent loop and output tokens, and it alters what the model reads or writes. The team replaces pasted reports with a tool that returns only the relevant page or fields. For spreadsheets they try code execution, which lets the model query the file in a sandbox. Suppose general guidance on a feature favors one setup while their latency method favors another: they record the conflict and run both on the eval to settle it.

**Round 3: tradeoffs.** Effort, fast mode and model choice come last, as would turning thinking off or limiting the longest task. These buy seconds with dollars, capability or answers, so the team weighs the time saved against what each one gives up.